**Q: I'm building an approval dialog on top of the Python Agent SDK, and I've been piecing together the wording from the tool name and its input dict. It's getting tedious. Does the SDK give me ready-made text?**

It does. The `ToolPermissionContext` passed to your `can_use_tool` callback in the Python Agent SDK carries three strings meant for a permission UI:

- `title` is the full prompt sentence, such as `Claude wants to read foo.txt`. Use it as the primary prompt text when it is present.
- `display_name` is a short noun phrase for the action, such as `Read file`, and suits a button label.
- `description` is a human-readable subtitle.

Each is typed `str | None`, so keep a fallback:

```python
heading = context.title or f"Allow {tool_name}?"
button = context.display_name or tool_name
subtitle = context.description or ""
```